**We're about to roll out Claude Enterprise. Our developers will be in Claude Code all day while marketers just use chat for copy. How should I think about limits for individuals?**

User-level spend caps are the tool for this. They set a consumption limit on an individual account, and they're essential when usage differs this much between roles. Before rollout, define consumption tiers by role type, such as light, standard, and power, so caps can be assigned and adjusted consistently. Start on the conservative side: raising a cap when a user asks is easier than walking back a conversation about an overage.